A conversation that gets prompt cache hits turn after turn but fills its context window faster than the visible text suggests fits a known pattern on the Claude API. Both effects follow when the model, for example Claude Fable 5.1, leaves its earlier reasoning in the context. Performance does not suffer from this retention. The material responsible for both the hits and the extra window usage is the set of kept thinking blocks from earlier turns.